Sub-agents, the specialized helpers that a Claude plugin can include, let Claude split work across separate context windows. They are worth considering for multi-source or long-running tasks. One sign is a workflow that pulls from several tools at once. Another is a task that regularly hits context limits because it processes too much in one pass.